`claude_code.cost.usage` is the Claude Code telemetry metric for cost per session in USD, used for budget tracking and cost analysis. Its companion, `claude_code.token.usage`, reports token consumption by type (input/output/cache) and helps teams understand usage patterns and optimize costs. The Claude Code ROI guide queries both in Prometheus, where the names use underscores:

```promql
# Total cost across all sessions
sum(claude_code_cost_usage_USD_total)

# Token usage by type (input/output)
sum(claude_code_token_usage_tokens_total) by (type)
```